During setup, Leila described her legal team as a small one, and a week later she realizes she also gave the wrong industry. She would like to fix a line or two without answering every question again. The configuration of the legal-builder-hub plugin, from Anthropic's anthropics/claude-for-legal repository, is a plain text file:

```
~/.claude/plugins/config/claude-for-legal/legal-builder-hub/CLAUDE.md
```

Leila can open it, read it and edit it directly for a quick change. The closing note of the plugin's cold-start interview, the setup conversation that writes this file, says that anything the user answered can be changed. For larger changes she could run `/legal-builder-hub:cold-start-interview --redo` for a full re-interview. The plugin's README adds that the file survives plugin updates.